**Strict tool use in an agentic workflow (Python SDK)**

Strict tool use supports multistep Claude API agents by validating several tools in one `client.messages.create` request. Each definition carries its own `"strict": True`. In this trip planner, `travelers` (1 to 6) and `guests` (1 to 4) are optional, the other fields are required, and neither tool accepts extra properties. Inputs are guaranteed to follow the schemas when the stop reason is `tool_use`.

```python
client = anthropic.Anthropic()
response = client.messages.create(
    model="claude-opus-5-6",
    max_tokens=1024,
    messages=[
        {
            "role": "user",
            "content": "Help me plan a trip from New York to Paris for 2 people, departing June 1, 2026",
        }
    ],
    tools=[
        {
            "name": "search_flights",
            "strict": True,
            "input_schema": {
                "type": "object",
                "properties": {
                    "origin": {"type": "string"},
                    "destination": {"type": "string"},
                    "departure_date": {"type": "string", "format": "date"},
                    "travelers": {"type": "integer", "enum": [1, 2, 3, 4, 5, 6]},
                },
                "required": ["origin", "destination", "departure_date"],
                "additionalProperties": False,
            },
        },
        {
            "name": "search_hotels",
            "strict": True,
            "input_schema": {
                "type": "object",
                "properties": {
                    "city": {"type": "string"},
                    "check_in": {"type": "string", "format": "date"},
                    "guests": {"type": "integer", "enum": [1, 2, 3, 4]},
                },
                "required": ["city", "check_in"],
                "additionalProperties": False,
            },
        },
    ],
)
print(response)
```